**How can my app tell how recently someone authenticated with Claude? With other providers I'd pass `max_age`.**

Read the `auth_time` claim, which tells you when the person last signed in. Your habit from other providers doesn't carry over to signing in with Claude (a beta feature): putting `max_age` in the authorization request doesn't make the person sign in to Claude again, and neither does `prompt=login`. Don't treat a completed flow as evidence of a fresh login just because the request contained one of those parameters. If recency matters to your app, look at `auth_time` after sign-in and base your decision on that value.